The breakdown-diagnosis skill in Anthropic's Claude for Manufacturing plugin gives Claude a two-part instruction for using the manufacturer's manual. First, Claude takes the fault code that the machine is displaying and matches it to the manufacturer's own troubleshooting tree in that manual. Second, it cites the page. The manual is one of five evidence sources the skill reads, and its troubleshooting trees are keyed to fault codes.